# Worked example: an MCP interest group call drifts off topic

Dana attends a Model Context Protocol (MCP) interest group call with engineers from competing firms. The call is a Project Meeting under the MCP Antitrust Policy, meaning a project-related or sponsored meeting, call, or forum. Four remarks follow, and each touches a subject that participants must not discuss in fact or appearance.

| Remark | Barred subject |
|---|---|
| "Here is what our product cost us to develop." | An individual company's current or projected cost of procurement, development, or manufacture of any product |
| "What share of the market do you hold?" | An individual company's market share for any product or for all products |
| "Are you bidding on that contract?" | Bids or intentions to bid, which are barred along with bid response procedures, specific contractual arrangements, and actual or projected changes in industry production, capacity, or inventories |
| "None of us should buy from that vendor." | Supplier matters that might exclude a supplier from a market or influence how firms deal with it |

A remark about a customer would be barred as well if it might influence the business conduct of firms toward that actual or potential customer.

Dana protests because the discussion appears to violate the policy. The group keeps talking, so she leaves the call, and she insists that her protest be noted in the minutes.

Afterward she wonders whether her company must hold back its competing product. It does not have to, because nothing in the policy prohibits or limits a participant's ability to make, sell, or use any product, or otherwise to compete. The policy offers general guidance only, so she takes her specific questions to her own legal counsel.